**How do I get started with AWS Agents for DevSecOps? Are there special commands to memorize?**

You talk to it in natural language. Install the AWS Agents for DevSecOps plugin for Claude Code, configure your AWS credentials, and then describe what you want. The plugin's example prompts show the range:

- "Investigate why my service is returning 500 errors"
- "Scan this directory for security vulnerabilities"
- "Run a pentest against my staging endpoint"
- "What's alarming in my Grafana dashboards?"

The first and last match the incident response and telemetry work of AWS Ops Agent, and the middle two match the scanning and penetration testing work of AWS Security Agent.